The text of rating comments written in Claude for M365, and any job role a user typed at onboarding or in a later survey, were once part of usage events that Anthropic's server passed to an outside company. That lasted until September 23, 2026; today Anthropic, not a third party, is the destination for usage events. The analytics service that received them before that date was Segment.